**Padlet and its connector for Claude**

Padlet is a visual board platform. Teachers, students, and teams use it to collect, organize, and share content on collaborative boards, and each of those boards is called a padlet. The Claude marketplace lists a Padlet connector under the tagline "Create and manage padlets". The connector links a user's own Padlet account via OAuth, which lets that user work with their padlets directly in conversation with Claude.

Building boards is one of the connector's capabilities. A user can create a padlet and organize it with sections, layouts, wallpapers, and appearance settings. The connector also handles the posts on a board: it can add, edit, arrange, pin, and sort them. On Freeform boards, it can draw connections between posts.

Two limits define its reach. The first concerns board formats. Padlet has a whiteboard format called Sandbox, and the connector does not yet fully support it, although it works with Padlet's other board formats.

The second concerns access. The marketplace listing states that all actions run against the authenticated user's Padlet account and respect Padlet's permission model. In the listing's words, "the connector can only see and change what the signed-in user could see and change in Padlet itself." A board that the user cannot view or edit in Padlet is therefore equally out of reach when the user works through Claude.